**Q: A typo in data entry counts as a QA issue, yes? I'm going by the NIH/FDA template in Anthropic's clinical-trial-protocol skill.**

The template places it under QC instead. In Section 10.1.8 of the template, found in the anthropics/healthcare GitHub repository, the example of a quality control (QC) issue is correcting errors in data entry. The example of a quality assurance (QA) issue is correcting procedures that are not in compliance with the protocol. Each site's Standard Operating Procedures (SOPs) for quality management should describe who will be responsible for addressing QA issues and QC issues.